**Q: I'm building my first MCP server. When should it ask the user something directly, and when should I just add another argument to my tool?**

In the Model Context Protocol (MCP), the deciding question is where the answer comes from. If the model can take the input from the conversation, make it a tool parameter. A flight number that the user already typed into the chat is a good example.

Elicitation, the feature that lets a server request information from the user mid-interaction, is for cases where the user has to decide or provide something while the server is processing a request. Confirming a deletion fits. So does a lookup that finds two matching customers and needs a person to choose which one is meant.